A Claude on-call agent like the one Anthropic uses for CI/CD failures requires a Claude Team or Claude Enterprise plan, according to Sachin Malhotra's August 18, 2026 article. The organization owner adds Claude to the on-call Slack channel via Claude Tag. That owner also helps connect Claude in the channel to the appropriate connectors and GitHub repo, and sets up Claude Code Remote. The last step is to add Claude to the incident channel and instruct it to monitor for incidents and immediately triage.